A trustee of a children's charity keeps asking vendors the same thing: do the people behind the technology share our outlook on care for kids? For RileyBot, a Claude-powered AI learning assistant for K-12 students, that question was central. Anthropic's case study says ethical alignment between Anthropic and RileyBot was crucial to their partnership. Adam Webster, RileyBot's architect, said: "As soon as I spoke to someone at Anthropic, I felt our missions were aligned." He described a sense of "we want to be careful and do good," and added, "That is super important when you're talking about education and children." The trustee can read this as Webster's impression from his conversations with Anthropic, and as one of his stated reasons for the partnership.